**Starting override classifiers together or in order**

A Claude Approvals rule with several overrides may read several classifiers. Starting all of them at the same moment is possible, at the price of paying for runs whose answers the verdict never used; the setting for that is `run: parallel`. If you set nothing, a lower override's classifiers normally hold until the overrides listed above it are done, which is the behavior of the default, `run: sequential`. Team and Enterprise organizations get Claude Approvals as a public beta.

```yaml
run: parallel
```